An online print shop shows customers two logo proofs and lets them ask questions. Prompts like "the one on top" are ambiguous, and later questions make it worse. On the Claude API, the fix is to put a short text label before each `image` content block, so the prompt and follow-up turns can refer to each picture by name. In the Python SDK, the `user` content array alternates label and image and ends with the question. Here `image1_data` and `image2_data` hold base64-encoded PNG data:

```python
client = anthropic.Anthropic()
message = client.messages.create(
    model="claude-opus-5-6",
    max_tokens=1024,
    messages=[
        {
            "role": "user",
            "content": [
                {"type": "text", "text": "Image 1:"},
                {
                    "type": "image",
                    "source": {
                        "type": "base64",
                        "media_type": "image/png",
                        "data": image1_data,
                    },
                },
                {"type": "text", "text": "Image 2:"},
                {
                    "type": "image",
                    "source": {
                        "type": "base64",
                        "media_type": "image/png",
                        "data": image2_data,
                    },
                },
                {"type": "text", "text": "How are these images different?"},
            ],
        }
    ],
)
print(message)
```

A later turn can then ask about "Image 2" directly.